**Claude in Chrome extension: organization must match Claude Code**

The Claude in Chrome extension has to be signed in to the same claude.ai organization as Claude Code for browser automation to work. This requirement applies to people who belong to more than one claude.ai organization. If the extension uses one organization and Claude Code another, Claude's browser tools return "Browser extension is not connected". Using the same claude.ai account in both places does not prevent the error.